**Skipping the model that already refused in this conversation**

After a refusal sends a Claude conversation to a fallback entry, later turns can begin on that entry directly. They do so when they share an object that records the entry's position in the list. Scope it to the requests that ought to switch as a group, whether that's a single conversation or something wider. In the beta client-side fallback middleware this object is `BetaFallbackState`, passed in Python like so:

```python
state = BetaFallbackState()
with state:
    ...  # requests that share the position
```